**Why can I download a 20 MiB PDF from my SSH session in Claude Desktop but not a 3 MiB text log?**

Your device is probably using the `limited` level of `remoteFileDownloads`, the key that governs downloads from a remote session's folders on an SSH host or in WSL. Under `limited`, the size cap depends on the kind of file:

- `.pdf`, `.docx`, `.xlsx`, and `.pptx` files: up to 25 MiB
- Images: up to 10 MiB
- Text files: up to 1 MiB

A 20 MiB PDF fits under its 25 MiB cap, while a 3 MiB text file is well over the 1 MiB allowed for text. The key requires Claude Desktop 5.1231.0 or later, and earlier versions never offer more than these limits.